**Letting Claude continue while a slow tool is running**

Suppose one of your tools takes a long time and you want Claude to carry on with other work in the meantime. On the Claude API, the Messages API feature for this is called async tools. Using it means building your own loop around the Messages API, because the SDK tool runner (the beta helper that executes tools and returns their results automatically) has no support for async tools.